The bash auto-approval allowlist in Claude Code holds commands that are approved automatically. Version 2.1.71 (March 7, 2026) added these commands to it:

```
fmt comm cmp numfmt expr test printf getconf seq tsort pr
```

Version 2.1.72 (March 10, 2026) added six more, reducing permission prompts for common read-only operations:

```
lsof pgrep tput ss fd fdfind
```